If a workspace plans as a no-op under the old build of Anthropic's Terraform provider but as an update under the new build, the outcome has moved up the ranking error > replace > update > no-op, where error is worst. The same holds when an update becomes a replace or an error. A second kind of regression is a difference between the plans in a value that the old provider's plan already knew. Workspaces of either kind are what `tfcompat OLD NEW`, in the anthropics/terraform-provider-anthropic repository, calls findings.